**Files API and code execution for tables and PDFs**

The Files API, used together with code execution, reduces context cost when tables or PDFs are sent to Claude. Code execution runs in a sandbox, and the sandbox earns its place only if the task has something to extract or compute. With no such work, it merely adds tokens and the pairing should be skipped. Images take a different treatment: downscale them to the size the task actually requires.